**How to set up an agent with its own number using AgentPhone**

These steps use the AgentPhone connector from the Claude marketplace to give an AI agent a working phone line.

1. **Create an account.** Sign-up is free at agentphone.ai.
2. **Connect to Claude.** The connection uses OAuth, a sign-in method in which you authorize access with an existing account, here your AgentPhone account. No API key is required in Claude.
3. **Create the agent.** AgentPhone agents can have their own number, voice, greeting and behavior. The tools for this area are `create_agent`, `get_agent`, `list_agents`, `delete_agent` and `list_voices`. Look through the voices with `list_voices`, then use `create_agent`.
4. **Buy a number.** The phone-number capability covers buying, listing, attaching and managing numbers in the US and Canada. Use `buy_number` for the purchase and `list_numbers` to review your numbers. A dedicated number can be bought on the fly, either by an agent or by you in Claude.
5. **Attach it.** Use `attach_number` to attach the number. Its counterpart is `detach_number`.
6. **Start communicating.** Once the number is in place, messages can be sent, received and answered, and voice calls can be placed. Each of these actions is a tool call made with full conversation context.

The number coverage that AgentPhone's listing names is the US and Canada, so plan step 4 around those two countries.